**Q: I'm reading up on Anthropic's Enterprise Frontier Safeguards and I'm curious how much testing it had. Were real companies involved before the public beta?**

They were. Anthropic announced Enterprise Frontier Safeguards (EFS), its misuse-detection offering for businesses, in September and opened it in public beta later. In between, Anthropic developed it further with over 100 customers. That group included a quarter of the Fortune 100, along with many companies in industries that have strict rules on data visibility, such as healthcare, financial services and law. Anthropic also named some of the enterprises that evaluated EFS in private beta: Bridgewater, Salesforce and Stripe were among them.